**How many skills ship with the Notion plugin for Claude Code, and where do they come from?**

Four, and they come from the Notion Cookbook. The specialized skills included in the Notion plugin for Claude Code are named Knowledge Capture, Meeting Intelligence, Research Documentation, and Spec to Implementation. Each covers a different kind of work: organizing information, processing meeting notes, structuring research findings, and turning specifications into actionable tasks, in that order. They are packaged in the plugin together with the Notion MCP server.